**Q: Is there a way to hook Contentsquare up to Claude?**

Yes. Contentsquare has a listing among the plugins in the Claude marketplace on claude.com, and the listing carries an "Add to Claude" button for adding it. The marketplace entry describes Contentsquare as an "experience analytics platform for digital businesses." In practice that means a product for studying what the users of a digital business do and why they do it. Once the Contentsquare plugin is added, the listing says you can put natural language questions about your analytics to Claude. The entry lives at https://claude.com/marketplace/plugins/contentsquare, where the plugin's tools are also listed by name.